Claude Haiku 5.5 has higher long-context prices for prompts over 100,000 tokens, and the US-only inference multiplier applies to those prices too. When a request to Claude Haiku 5.5 sets `inference_geo: "us"`, which restricts inference to US-based infrastructure, it is billed at 1.1x. For a prompt above 100,000 tokens, the 1.1x is applied to the higher long-context price.